**Building a multi-step research agent on Google Cloud's Google-managed Claude offering. Through which API do I get context compaction there, Messages or Managed Agents?**

Use the Messages API. On Claude Models on Google Cloud (Google managed), threshold compaction (automatic summarization of older context at a token threshold) is listed only for the Messages API, in beta; Managed Agents is not listed. Both Microsoft Foundry variants, hosted on Anthropic and hosted on Azure, are the same in this respect. With the Messages API you opt in yourself: add a `compact_20260112` edit to `context_management.edits` and send the beta header `compact-2026-01-12`. Note the similarly named Claude Models on Google Cloud (Anthropic managed), a different platform that does list Managed Agents for this feature.